Investigating a claim and deciding it are separate kinds of action for the claims adjuster agent that the Claude Cookbook guide "Cost Optimization on the Claude API" builds for fictional Acme Insurance. For investigation, eight actions are available via tools, including ones that retrieve the claim, policy, fraud score, repair estimate and photos. For the decision, the loop looks out for one of four terminal verdicts: `approve_claim`, `deny_claim`, `route_to_supervisor` or `refer_to_siu`.